# Worked example: a workflow fanout runs into the weekly limit

Priya uses Claude Code on a Max subscription and starts a large workflow fanout. A subagent, one of the helper agents doing part of the work, stops with `Agent terminated early due to an API error`, and the detail after the colon points to a usage limit. Her next request is blocked:

```text
You've hit your weekly limit · resets Mon 12:00am
```

**Why weekly, when her session window hadn't reset?** Usage is counted against the session and weekly allowances together, and a single heavy burst like this fanout can drain the weekly one first. Her plan's rolling allowance is spent, so Claude Code blocks requests until Monday 12:00am.

**What she does.** She runs `/usage` to confirm her limits and reset times. Not wanting to wait, she runs `/usage-credits`, which buys additional usage on Pro, Max, and Ultra. A Team or Enterprise user running it would be requesting usage from an admin. Upgrading her plan at claude.com/pricing would raise the base limits. With the underlying error cleared, she asks Claude to retry the task; resuming the subagent was the alternative.

**A variation.** Had the message read `You've hit your Opus limit · resets 3:45pm`, she could have used `/model` to leave the Opus family. The next request would then re-read the whole conversation without cache hits, since every model keeps a separate prompt cache.

**For next time.** Claude Code can give notice such as `You've used 85% of your session limit · resets 3:45pm` before a window is spent. Priya adds the `rate_limits` fields to her custom status line to track what remains. In the Desktop app, the usage ring serves that purpose.